**Custom content documents: control over citation granularity**

A custom content document is one of three document types that the Claude API citations feature accepts, alongside plain text and PDF. It gives the developer complete control over citation granularity, meaning how large a piece of text a citation points to. Plain text documents work differently: the API automatically chunks them into sentences and cites those sentences. With a custom content document, the developer supplies the chunks instead. Citations, which let Claude point to the sources behind its answers about documents, are supported on all current Claude models.